A team of three is planning a local tool for coworkers who use Claude Desktop. One member prefers Python, another wants to ship a compiled binary, and the third worries that choosing JavaScript would force every coworker to install Node.js first.

Each of those options works for a desktop extension, the single-click package that installs a local MCP (Model Context Protocol) server in Claude Desktop. Desktop extensions support three kinds of MCP server: Node.js, Python, and binary. The third member's concern goes away because Claude Desktop includes a built-in Node.js environment. Coworkers can run a Node.js extension without installing Node.js on their computers.